**My agent builds POST payloads from text it has been reading. Can I keep its API key out of those payloads?**

Yes. Create the Claude Managed Agents (beta) `environment_variable` vault credential with header substitution only:

```json
"injection_location": {"header": true}
```

The sandbox holds a placeholder, and the real secret is swapped in as a request goes out. When you supply the `injection_location` object at creation, any field you leave out becomes `false`, so `body` ends up off and only request header values receive the secret.

Your concern matches the reasoning behind this setting. Payloads are often put together from content the agent is handling, which makes the body the wider exposure surface. Most services look for an API key in a header anyway, so the narrower configuration usually fits. A placeholder that does land in the body is sent as literal text.